**Q: I already know agents from other frameworks and mainly want the API surface. Which Claude Agent SDK building blocks do the early stages of the agent-sdk-workshop guided demo cover?**

Each stage of the Python demo introduces its own primitive, meaning a basic SDK building block:

- **Stage 0, basic chat:** `ClaudeSDKClient` together with `system_prompt`. All switches in `config.py` are `False`.
- **Stage 1, tools:** the `@tool` decorator, which defines a custom tool, and `create_sdk_mcp_server`, which bundles tools. You reach it by setting `ENABLE_TOOLS = True`.
- **Stage 2, sub-agents:** `AgentDefinition` together with the `Task` tool. You reach it by setting `ENABLE_SUBAGENTS = True`.

For custom tools, then, look at Stage 1. For delegation from one agent to another, look at Stage 2.